The "Drugs/Biologics Only" quality checks of Anthropic's clinical-trial-protocol skill (healthcare plugin, anthropics/healthcare repository) cover nine items of research. They are classification (OTC or Rx, controlled schedule, new chemical entity or NCE status), the regulatory pathway (NDA, ANDA, 505(b)(2) or BLA), documented CFR references, an identified reference drug and the pathway's clinical data requirements. The remaining four are Investigational New Drug (IND) requirements with clinical hold risks, ICH guidelines E6, E9 and E10, special population needs (pediatric, geriatric), and manufacturing/CMC considerations for biologics.